The contact-center skill of the Zoom plugin, in Anthropic's knowledge-work-plugins repository, adds two notes to its list of Zoom Contact Center environment variables. It observes that Contact Center implementations often mix OAuth credentials with flow/campaign keys. It also gives a warning: "Keep OAuth secrets and campaign keys out of client-side source control." The listed variables include an OAuth secret, `ZOOM_CLIENT_SECRET`, and a campaign key, `ZCC_CAMPAIGN_API_KEY`.